Naming a Claude Code mod something that starts with `claude-` causes validation to fail, because such names are among those reserved for Anthropic's own plugins. The value in question is the manifest's `name` field. To catch this before handing the mod to others, point `claude plugin validate` at the mod's directory from your shell:

```bash
claude plugin validate ./first-mod
```